Before a budget review, a procurement manager named Hassan asks his company's developer to pull the telephone subscription details out of Zoom and into a dashboard. The developer wonders how many calls are involved and whether any of them change something. The Phone Plans tag of the Zoom Phone API has exactly two operations, and both use GET.

```
GET https://api.zoom.us/v2/phone/calling_plans
GET https://api.zoom.us/v2/phone/plans
```

The first, `listCallingPlans`, lists calling plans. The second, `listPhonePlans`, lists plan information. The tag contains no POST, PATCH, PUT or DELETE operation. These entries come from the Zoom Phone reference of the Zoom plugin in Anthropic's knowledge-work-plugins repository, an inventory that mirrors Zoom's official API Hub OpenAPI document. The developer looks up each operation's exact scopes on its API Hub page.